# Pull request: port the session worker to Claude API Go SDK v2

**Why.** Go SDK v2 uses API version `2026-10-21`. It removes the enum types of required fields that can hold only one value, and our Managed Agents worker (beta, under `client.Beta`) referenced several of them. The JSON on the wire is the same as before.

**Event dispatch.** The handler now matches a string literal:

```go
// Old
switch event.Type {
case string(anthropic.BetaManagedAgentsAgentMessageEventTypeAgentMessage):
}

// New
switch event.Type {
case "agent.message":
}
```

**Our own declarations.** One struct field of ours had been declared with a removed enum type. It now has the SDK field's new type, `constant.AgentMessage`, from the `shared/constant` package. Where we need the value itself, we call `constant.ValueOf[constant.AgentMessage]()`.

**Constructors with one argument fewer.** A union constructor builds one variant of a union type. We dropped the `type_` argument from calls to `BetaManagedAgentsEventParamsOfUserToolConfirmation` and `BetaManagedAgentsEventParamsOfUserDefineOutcome`. Three more constructors lose it, though the worker does not call them: `BetaManagedAgentsDeploymentInitialEventParamsOfUserDefineOutcome`, `BetaManagedAgentsMultiagentRosterEntryParamsOfBetaManagedAgentsAgents` and `BetaManagedAgentsMultiagentRosterEntryParamsOfBetaManagedAgentsAdvisors`. In the latest Go SDK version those last two end in `Agent` and `Advisor`, with no `s`.

**Constructors that no longer exist.** `BetaManagedAgentsEventParamsOfUserInterrupt` accepted nothing except the type, so v2 removes it. The interrupt path now points the union's field at an empty struct:

```go
anthropic.BetaManagedAgentsEventParamsUnion{
	OfUserInterrupt: &anthropic.BetaManagedAgentsUserInterruptEventParams{},
}
```

For the same reason v2 removes `BetaManagedAgentsMultiagentRosterEntryParamsOfBetaManagedAgentsMultiagentSelfs`, `BetaManagedAgentsCredentialNetworkingParamsOfUnrestricted` and `BetaOutputBehaviorParamOfCreateNew`. A search found no calls to them. Open branches that use any of the three should apply the same fix and set the matching union field to a pointer to its empty struct.